**Q: Default fonts, sizes and margins for S&P Global tear sheets?**

In the S&P Global plugin's `tear-sheet` skill (Anthropic's anthropics/financial-services repository), the default font is Arial. Sizes are given in half-points for docx-js, the JavaScript library that builds the Word file, so each size value is double the point size:

- Company name: 18pt bold (size 36)
- Section headers: 11pt bold (size 22), in the primary color
- Body text: 9pt (size 18)
- Table text: 8.5pt (size 17)
- Footer/disclaimer: 7pt italic (size 14)

Per-template overrides are set in each reference file's Formatting Notes. The page is US Letter portrait with 0.75-inch margins, written as 1080 DXA on all sides.